A platform engineer looks after a repository where Claude skills are scattered across several library folders. She wants a listing that offers just two of them, one from each of two libraries, and is unsure how to write their locations.

Her case is a skill-bundle plugin, a Claude Code marketplace entry that declares skills directly with `"strict": false` and a `skills` array when the repository has no `.claude-plugin/plugin.json`. The README of anthropics/claude-plugins-official sets two rules for the array. Each path is relative to `source.path`, the `path` value inside the entry's `source` object. Each path also points at a directory containing a `SKILL.md`, so she names the folder and not the file.

Paths can reach deeper than a single level, which lets her expose a curated subset across multiple library subdirectories:

```json
"skills": ["./libA/skill-1", "./libB/skill-2"]
```